**What happens if I send an old Claude OAuth refresh token again?**

*One of our workers had a stale refresh token cached and submitted it a few minutes after another worker had refreshed. I expected just that call to fail, but the customer's whole connection stopped working.*

That matches the rule for `billing:attribution` connections, the ones that bill a customer's Claude organization, in Claude Platform OAuth (beta). A refresh issues a new refresh token in place of the one you sent. If the replaced token shows up again more than 30 seconds later, the connection's tokens are all revoked, and that includes the access token currently in use.

A few minutes is past the 30-second mark. Have your workers read the latest stored refresh token instead of keeping their own copies.